# Worked example: filling in managed-settings.json for Claude for Government

An administrator is connecting the Claude Code command-line tool, which is in early access in Claude for Government, on laptops that also run Claude Desktop. Running `claude --version` shows a release at or above 2.1.336, the minimum for this setup. She starts from the standard managed settings:

```json
{
  "forceLoginMethod": "gateway",
  "forceLoginGatewayUrl": "https://<claude-for-government-host>/gateway-api",
  "env": {
    "CLAUDE_CODE_DISABLE_NONESSENTIAL_TRAFFIC": "1",
    "DISABLE_TELEMETRY": "1",
    "DISABLE_ERROR_REPORTING": "1",
    "CLAUDE_CODE_DISABLE_OFFICIAL_MARKETPLACE_AUTOINSTALL": "1",
    "ANTHROPIC_CUSTOM_HEADERS": "",
    "CLAUDE_CODE_EXTRA_BODY": "",
    "CLAUDE_CODE_EXTRA_METADATA": "",
    "NODE_TLS_REJECT_UNAUTHORIZED": "1",
    "NODE_EXTRA_CA_CERTS": ""
  },
  "parentSettingsBehavior": "merge"
}
```

The first three top-level keys are required, as is each variable inside `env`, so she deletes none of them. Three decisions remain.

**Which host goes in the URL?** `forceLoginGatewayUrl` tells the **Cloud gateway** sign-in screen where to connect. Her agency has no hostname of its own for the service, so she replaces `<claude-for-government-host>` with the domain used to access Claude for Government, which is the host in the Claude Desktop `bootstrapUrl`. With an agency-specific hostname, she would ask the Anthropic representative for the right address. No credentials appear in the URL.

**Is a certificate bundle needed?** `NODE_EXTRA_CA_CERTS` takes the path to the agency's certificate authority bundle when devices need one, which TLS inspection can make necessary. These laptops need none, so the value stays empty. `NODE_TLS_REJECT_UNAUTHORIZED` remains `"1"` either way, because that keeps certificate checking on.

**Does `parentSettingsBehavior` apply?** It does, since the laptops run Claude Desktop. Where these managed settings govern Claude Desktop's sessions, `"merge"` places the policy supplied by Claude Desktop, Code's sandbox included, beneath them. If the key were missing, Claude Code could ignore that policy.